A fixed-position footer can pass inspection in Chrome's device emulator and still hide important content on a real device once the iOS Safari address bar expands. Similar surprises come from viewport height shifts caused by notches, dynamic toolbars and soft keyboards, and from touch targets that turn out cramped on actual phones. These cases, given in Anthropic's October 10, 2025 article "Build responsive web layouts", show why browser simulators like the Chrome DevTools responsive design mode only approximate how physical devices behave.